Athena Intelligence, a startup with an autonomous agent for knowledge work, split its workload between two Claude models at the time of Anthropic's case study. Claude Sonnet 4.5 handled the bulk of autonomous workflows. Claude Opus 4.6 took on harder problems, such as multi-entity financial modeling, deep legal research across large document sets, and compliance workflows that require high precision.